**What limits an admin-scoped token**

A service account's roles set the boundary on what its token can do, even when that token has `org:admin` scope. As for the rules that grant this scope, the Console is where they are managed. Both points come from the Anthropic Terraform provider's documentation of the `anthropic_service_accounts` data source, where they appear in the description of the org-level role attribute, `organization_role`, whose values are "admin" and "developer".